An astronomy club's stargazing chatbot has a script that downloads very fine-grained Claude usage and then sums it in code to produce hourly and daily views. The volunteer who maintains it would like the totals to arrive already summed.

The `bucket_width` query parameter does that. On `/v1/organizations/usage_report/messages`, part of the legacy Usage and Cost API for Claude Console organizations, it sets the fixed interval into which usage is aggregated. Minute-level analysis calls for `1m`, daily patterns call for `1h`, and weekly or monthly reports call for `1d`. To see which hours of one day are busy:

```bash
curl "https://api.anthropic.com/v1/organizations/usage_report/messages?\
starting_at=2025-01-15T00:00:00Z&\
ending_at=2025-01-15T23:59:59Z&\
bucket_width=1h" \
  -H "anthropic-version: 2026-10-21" \
  -H "x-api-key: $ANTHROPIC_ADMIN_KEY"
```

The call needs Admin API credentials. A new integration should use the beta Usage and Cost Analytics API.